When someone on the Higgsfield AI platform needs help thinking through creative decisions and getting ideas into production, the Claude-powered component for that work is Higgsfield Supercomputer. That description comes from the Higgsfield AI listing on the Claude Marketplace, which presents Higgsfield as a creative production platform for marketing teams, agencies, and filmmakers.